**Quantities must come in steps of 12. `multipleOf`?**
*Claude structured outputs, raw schema.*

That request gets a 400 error. Structured outputs (Claude responses constrained to your JSON Schema) don't support numerical constraints, a category that includes `multipleOf`, `minimum` and `maximum`. Declare the field as a plain `integer` or `number` and test the step or range yourself afterward.

When the legal values are few, list them instead, because `enum` accepts numbers:

```json
{ "type": "integer", "enum": [12, 24, 36, 48] }
```

Building the schema through an SDK is another route, since most SDK helpers can transform a schema that uses unsupported constraints. Keep in mind that certain rules and limits are different on Claude 5.5 and earlier models.